**A minimal request that makes Claude produce an Excel file**

*What does the smallest working Python call look like for getting an Excel file out of Claude?*

Use Anthropic's pre-built `xlsx` Agent Skill. List it in the `container` parameter of the Messages API and add the code execution tool, which every Skill requires. This example uses `claude-opus-5-6`:

```python
client = anthropic.Anthropic()

response = client.messages.create(
    model="claude-opus-5-6",
    max_tokens=4096,
    container={
        "skills": [{"type": "anthropic", "skill_id": "xlsx", "version": "latest"}]
    },
    messages=[
        {
            "role": "user",
            "content": "Create an Excel file with a simple budget spreadsheet",
        }
    ],
    tools=[{"type": "code_execution_20250825", "name": "code_execution"}],
)
```

`type` and `skill_id` are required, while `version` is optional. The response identifies the finished workbook by a `file_id`, which you download through the Files API.